**Finding which folders a Cowork task used**

When a user connects folders to a Cowork task, the paths of those folders travel with the task's OpenTelemetry events as an array of strings. The attribute that holds them is `workspace.host_paths`. The same events carry the value `non-interactive`, which Cowork reports as its terminal type in the `terminal.type` attribute. Both fields belong to the standard attribute set of Cowork monitoring on Team and Enterprise plans.